**Worked example: moving a plugin to Claude Code 2.1.292**

Priya maintains a plugin that contains a skill, an agent and a mod (plugin code that hooks Claude Code events). She upgrades to 2.1.292, released October 6, 2026, and reruns her tests.

```
claude plugin test
```

Two tests that used to pass now fail. One has a failing `expect` inside a hook that the test itself registered, and the other supplies a stub answer that the engine refuses. Earlier versions passed both cases silently, and 2.1.292 turned them into failures. Priya fixes the assertion and the stub.

Her build script generates names by joining several labels, and one agent name has grown to 300 characters. Version 2.1.292 set the maximum at 256, so the agent name is rejected. The skill's equally long `name` is handled more quietly: a skill's or plugin file's `name` over the limit is ignored. She shortens both.

Next she uses two features that the release added for mods. Hooking `prompt.autocomplete` lets her add rows to the autocomplete list in the prompt box. Her `agent.spawn` hook also starts to see workflow agents, each with its run and index, and can refuse them.

Last, she shortens the install instructions to one command:

```
claude plugin install <plugin> --marketplace <source>
```

The `--marketplace` option, also new in 2.1.292, adds the marketplace if it is missing and then installs the plugin from it. The policy checks of `claude plugin marketplace add` still apply.